Priya, a platform engineer at a logistics firm, is planning how her team will look after the jobs that run on their own machines, and she wants a complete map of the available operations before she writes any tooling. The beta Environments part of the Claude API reference gives her that map under the heading Work. These endpoints manage work items in an environment, and all of them sit under one path:

```
/v1/environments/{environment_id}/work
```

There are eight operations: Get Work Item, Poll for Work, Acknowledge Work, Record Heartbeat, Stop Work, List Work Items, Update Work Item and Get Queue Statistics. Since each path contains `environment_id`, every call Priya makes concerns one particular environment.